On Claude Platform, the Enterprise Frontier Safeguards (EFS, in beta) application can request up to three things at once. It covers EFS, and it covers Enterprise Data Controls. It also covers a data retention exemption for Covered Models, which are the models that require data retention. That third item is conditional: it is included only for an organization that already has Legacy zero data retention (Legacy ZDR), and the exemption doesn't turn Legacy ZDR on.